When users decide what gets sent to Claude, request length becomes unpredictable. An app that summarizes uploaded PDFs might receive a two-page memo followed by a 500-page manual. Two risks follow: an oversized request fails, and cost rises with length, which matters to a company that wants to cap the price of one summary. The Claude API handles this with token counting, which measures a request's input tokens ahead of sending so the app can hold back anything too large for the model or too expensive.